**Q: Two bug reports came in for our Android app on the Zoom Meeting SDK: one user had the wrong passcode, and another had no camera available. My hunch is that these are different kinds of failure. Am I right?**

Your hunch matches the Android Lifecycle Workflow guide in the partner-built Zoom plugin for Claude, part of Anthropic's knowledge-work-plugins repository. The guide groups failures into categories called failure domains, and the two reports land in separate ones. A wrong passcode is a join/start parameter mismatch, the domain that involves the meeting number, the passcode or the meeting type. An unavailable camera is a device/media state mismatch, the domain that involves permissions, the audio route or camera availability.